**Q: We've got a product launch coming up and I want several posts that build up to it over a few days. Does the Antwork plugin for Claude have anything for that?**

It has `antwork-campaign`, a skill for running a multi-post campaign or launch week through Antwork, the social-media toolkit listed in the Claude marketplace. The skill's description defines this as a sequence of posts spread over days that build toward a goal. A product launch is one of the goals it names, along with an event, a sale and an announcement, so your launch sequence matches what `antwork-campaign` is meant for.